# Briefing: Release Checks from the Zoom Meeting SDK Android Runbook

**Document.** `RUNBOOK.md`, the Meeting SDK Android 5-Minute Preflight Runbook, sits in `skills/meeting-sdk/android` within the partner-built Zoom plugin for Claude in the anthropics/knowledge-work-plugins repository on GitHub. Its stated use is as a pass to make before deep debugging of a Zoom Meeting SDK integration on Android.

**Standing.** By its own description the runbook is a recommended operational convention. The skill does not require it, and `SKILL.md` is the skill's entrypoint.

**Version warnings.** Two items in the runbook are tied to releases. Because SDK and API names can drift by version, the names in use should be validated against the docs or raw docs before release. Separately, the quarterly version enforcement windows should be re-checked before release updates.

**Cleanup.** The same check that covers upgrades also covers teardown. The app should leave the meeting and release SDK resources cleanly, and it should remove its listeners and subscriptions when a component or the app is torn down.

**Quick probes.** The runbook names three short tests of whether the integration is working:

- Init and auth succeed before any attempt to join or start.
- On the target platform, the join/start flow completes once, with no stale state.
- Audio, video and share, the core media controls, respond to expected events.

**Where to validate names.** The runbook lists the official docs at https://developers.zoom.us/docs/meeting-sdk/android/ and https://marketplacefront.zoom.us/sdk/meeting/android/index.html among its checkpoints.